A Zoom Phone recording's `download_url` can return 401 or 403, and requests for recordings or transcripts can fail with this message:

```
Invalid access token, does not contain scopes
```

The phone reference in the partner-built Zoom plugin for Claude (anthropics/knowledge-work-plugins) answers both cases the same way. Generate a fresh token from the app that owns the needed scopes. After any scope change, re-authorize, and verify the scope set on the token itself, not just the app configuration.